**Reading the "cannot be modified" thinking error**

An error message containing `` `thinking` or `redacted_thinking` blocks in the latest assistant message cannot be modified `` points at the application's own code. On the Claude API it arrives as a 400 `invalid_request_error` when a conversation continues after a tool call, and it means the application altered Claude's thinking blocks before sending them back. The fix has two steps in order: resend the entire assistant message unchanged, then append the `tool_result`. In this Python sketch, the variables belong to the application.

```python
history.append(assistant_message)    # entire message, unchanged
history.append(tool_result_message)  # carries the tool_result
```